**Q: Some of our Purview labels encrypt whatever they're applied to. I figured those can stay off Claude's block list, since the encryption already locks Claude out. Fair?**

Add them anyway. With sensitivity label blocking, a beta for Claude Enterprise plans, you shouldn't rely on encryption alone to keep content from Claude. Each Microsoft Purview sensitivity label that encrypts content needs to be on your list if you want it blocked.

An Owner or Primary Owner can do this in Organization settings > Data and privacy. Open "Blocked sensitivity labels," click "Add labels," then search for and select each encrypting label you want blocked.